**Foreground and background subagents in Claude Code**

A subagent is a specialized AI assistant that handles a task in its own context window, and Claude Code can run one in either of two modes. A foreground subagent blocks the main conversation until it completes, and its permission prompts are passed through to you as they come up. A background subagent runs concurrently, which leaves you free to continue working in the main conversation while it does its task.